Fresh content from Claude's web fetch tool comes with added latency, since bypassing the cache makes fetches slower. The trade is worth making only when a source changes rapidly or when a user has asked outright for the current version of a page. For those cases, a tool definition on `web_fetch_20260309` or a later version turns caching off through the `use_cache` parameter:

```json
{"type": "web_fetch_20260309", "name": "web_fetch", "use_cache": false}
```